Agentic SOAR is the name that Anthropic's "Zero Trust for AI agents" guide (May 27, 2026) gives to agentic security operations. The guide explains how to run these operations fast enough to contend with AI-accelerated attackers. It also covers compliance alignment for regulated industries, including healthcare, finance, and government.